**Is there an endpoint that tells my code what Haiku 5.5 supports, or do I have to read the numbers off a web page?**

Use the Models API. It lets your program query the limits and capabilities of Claude Haiku 5.5 directly, so a script or service can look them up instead of relying on values someone copied by hand. On the Claude API the model is identified as `claude-haiku-5-5`. For reference, its published specifications include a 1M-token context window, 128K maximum output tokens on the synchronous Messages API, adaptive thinking, and text and image input with text output.